LiteLLM's generic `reasoning_effort` kwarg is something the eval-audit-and-sweep skill's sweep guide tells Claude to avoid. According to the guide, the kwarg maps to the legacy `thinking.type.enabled` form, which Opus 4.7 rejects, and it mislabels cells (model and parameter combinations) on older models. The advice is to send the native Anthropic parameters instead. Because this parameter surface has moved between releases, the guide also says it is usually worth re-checking the extended-thinking and effort docs before patching an eval harness.